The dcf-model skill in Anthropic's anthropics/financial-services repository sets a default fill palette for its discounted cash flow workbooks:

- Section headers: dark blue `#1F4E79`, white bold text
- Sub-headers and column headers: light blue `#D9E1F2`, black bold text
- Input cells: light grey `#F2F2F2` or plain white, blue font
- Calculated cells: white
- Output rows such as per-share value and EV (enterprise value): medium blue `#BDD7EE`, black bold font

It says not to add greens, yellows, oranges or multiple accent fills. Templates or explicit color preferences from the user always override these defaults.